**Q: Some empty cells in my alts brief say "not available" and others say "pending". What's the difference?**

The alts-brief skill in Anthropic's Claude for Financial Advisors plugin uses two markers in its position and metrics tables. "not available" means a platform answered and does not hold the field, or did not state it when asked. A line under the table gives the platform's reason. "— pending [source]" means nothing has answered for the figure yet, and the bracket names what would supply it: a platform not yet connected, a `PARTIAL` read, a call that returned an error, a fund document or the advisor. What the reads returned decides which marker applies, not who could still supply the field.